**Q: Someone told me you have to "diff a Bundle" to get the ID of an Anthropic-made plugin for Claude Tag. How does that work, and do I repeat it per Bundle?**

The Plugins API doesn't list plugins that Anthropic publishes, so the ID comes from a before-and-after comparison:

1. Pick a Claude Tag Bundle that should run the plugin. Adding it means its hooks and MCP servers run in the Slack sessions that use that Bundle.
2. Read the Bundle's plugins with the Claude Tag API and keep `plugin_ids`.
3. Add the plugin to that Bundle in claude.ai.
4. Read the plugins again. The new `plugin_` entry is the ID.

Once is enough, since that ID also works with other Bundles. The Claude Tag API is in beta, for Claude Enterprise organizations only.